An architecture firm's drawing-review tool is bringing in a contractor, and the developer assumes that read-only access shows just names and IDs. On Claude Platform on AWS it reaches actual content. The `Get*` and `List*` wildcards, found in the managed IAM policies `AnthropicReadOnlyAccess`, `AnthropicInferenceAccess`, and `AnthropicLimitedAccess`, grant read access to all content in every workspace:

- file contents
- skill contents
- batch results
- session conversation history
- memory store contents

`GetFile`, for example, authorizes both metadata and the download at `GET /v1/files/{id}/content`, and `GetBatchInference` covers batch results as well as batch metadata. If the contractor should only see which files exist, the developer skips the managed policy and writes a custom one that allows `aws-external-anthropic:ListFiles` without `GetFile`.